The founder of a small travel startup sees her booking agent finish few of its test tasks and is ready to pay for a bigger model. Her co-founder asks whether the model is really the weak part.

In Anthropic's eval-audit-and-sweep skill, written for the "Picking the Right Model" workshop, the audit checklist separates the model from its scaffold, the surrounding tools, budgets and templates the agent runs in. When an agent scores poorly, the checklist says to check how much is due to each. A missing tool, an overly tight step or turn budget, a retry policy that gives up early, or a prompt template that drops part of the context can all look like capability gaps from the outside.

Where practical, she can vary the scaffold while holding the model fixed, or do the reverse, to attribute the results to the right layer.